**Q: Annotations for an MCP tool that saves a file uploaded from Claude?**

Set three values in the tool's `annotations`: a `title`, `readOnlyHint: false`, and `destructiveHint: true`. This applies to a tool on your remote MCP server that saves a user's file received through the experimental File Uploads and Downloads extension (`io.modelcontextprotocol/files`). For a tool that stores a PDF in a folder, the definition begins as follows, with `inputSchema` left out:

```json
{
  "name": "save_to_folder",
  "description": "Save a file to a folder",
  "annotations": { "title": "Save to folder", "readOnlyHint": false, "destructiveHint": true }
}
```

The `annotations` object is a sibling of `name`, `description`, and `inputSchema`. The file argument itself is marked separately, with `x-mcp-file` inside `inputSchema`.